Halfway through adding her own samples to a published atlas model, a second-year graduate student gets stuck. The reference is loaded and frozen, her data is mapped onto it, and she is unsure what to train and with which settings.

In the scArches example of the scvi-tools label transfer guide, part of Anthropic's bio-research plugin, only the query-specific parameters are trained. The query is her new, unannotated dataset. scArches exists to extend a scANVI reference model without retraining it from scratch, so the training call is made on the query model that `load_query_data` returned:

```python
scanvi_query = scvi.model.SCANVI.load_query_data(adata_query, scanvi_ref)

scanvi_query.train(
    max_epochs=200,
    plan_kwargs={"weight_decay": 0.0}
)
```

The example allows up to 200 epochs and sets weight decay to 0.0 through `plan_kwargs`.